**Can a strict tool have an optional parameter?**

Yes. A user who says "Search for flights to Tokyo departing June 1, 2026" gives no passenger count, and a strict tool on the Claude API can allow for that. Define `destination`, `departure_date` and `passengers` under `properties` of a `search_flights` tool that has `"strict": True`, then finish its `input_schema` in Python with:

```python
"required": ["destination", "departure_date"],
"additionalProperties": False,
```

The property becomes optional simply by being left out of the `required` array.